# Worked example: proposing a table change with `doc-schema`

Suppose a plan written with html-plan, a plugin in Anthropic's claude-plugins-community repository, replaces the `state` column of a `scheduled_messages` table with a constrained `status` column. The `doc-schema` block presents a data shape as text in its own language, which here is SQL.

```html
<doc-schema id="table" lang="sql" diff title="scheduled_messages" caption="Green is proposed. Red goes away.">
<script type="text/plain">
 CREATE TABLE scheduled_messages (
   id       uuid PRIMARY KEY,
-  state    text NOT NULL,
+  status   text NOT NULL CHECK (status IN ('scheduled','sent','failed')),
   send_at  timestamptz NOT NULL
 );
</script>
</doc-schema>
```

Start with the attributes. `lang="sql"` cannot be omitted, because `lang` is required; other values include `ts`, `proto`, `json`, `py` and `graphql`, or whatever language the project states the shape in. Had the project been untyped, the skill's advice would be a JSDoc typedef, or an object literal with a comment per key, under `lang="js"`. The `title` names the block, and `id="table"` lets the reader's edits survive a reload.

Next comes `diff`. The old `state` line begins with `-`, the new `status` line with `+`, and every unchanged line with a leading space. To cite a shape that already exists, the author writes `src="path" lines="a-b"`, and the block is filled from the file.

This table is short enough to show whole. For a wider one, the skill says to show the 5 to 10 members that matter and then a comment like `// … 14 more`. Any notes are comments in the schema's language, each one clause long.

Once the page is open, the reader can comment on a single line or press **Edit** to alter the shape. An edit comes back as a diff.